In the travel demo of Anthropic's anthropics/commerce-agents repository, `nightly_rate` is added to both `price_bearing_fields` and `listing_update_blocked_fields` on the merchant side. On the shopping side, dated searches are asked to include `travel_date`, and a `domain_rules` line covers naming places. These settings come from the merchant and shopping agent configs, which share one file, `api/agent_config.py`.